Pre-selecting one option from a fixed list in an MCP elicitation form (an on-demand request for user input) comes with a constraint: the chosen default has to appear among the allowed values. Those values go in the required `enum` array, next to `type: "string"` and the optional `title`, `description` and `enumNames`. This is EnumSchema as extended by the Model Context Protocol proposal SEP-1034 (2025-07-22, Final). Its list-related TypeScript fields are:

```typescript
enum: string[];
enumNames?: string[];
default?: string;
```

Protocol changes after finalization are tracked in the current specification and changelog, not in SEP-1034.